**Overriding `defaultMode` when launching Claude Code**

Settings files in Claude Code can define a permission mode through `defaultMode`. To begin a session in some other mode, such as `plan`, there is no need to change those files, since a launch flag takes priority over them. The flag is `--permission-mode`:

```bash
claude --permission-mode plan
```

Apart from `plan`, the allowed values are `default`, `acceptEdits`, `auto`, `dontAsk`, and `bypassPermissions`. Claude Code also understands `manual` here and treats it as an alias for `default`.